Priya runs online marketing for a homewares retailer. The company's customer data, campaigns and site search are all managed in Bloomreach, and she already uses Claude every day for writing and planning. She wants to know whether Claude can work with those Bloomreach accounts directly.

The answer is Loomi Connect, a plugin listed in the Claude marketplace. The listing describes it as "Bloomreach's layer for exposing commerce intelligence, marketing, analytics, and search." Its purpose is to let Claude work with a user's Bloomreach Marketing and Bloomreach Search accounts, the two places where Priya's work is kept.

To begin, she opens the Loomi Connect listing and uses its "Add to Claude" link. Claude can work with her Marketing and Search accounts after she signs in with Bloomreach SSO (single sign-on), provided that her Bloomreach account has Loomi Connect enabled.